**Q: When I paste a URL into `claude plugin marketplace add`, how does Claude Code decide between cloning a repo and downloading a file?**

It looks at the form of the URL. You get a `git` marketplace source, meaning a repository to clone, from a `user@host:path` URL or from an `http://` or `https://` URL that does any of these:

- ends in `.git`
- contains `/_git/`
- names a github.com or gitlab.com repository

Append `#ref` to pin a ref on a `git` source.

Any `http://` or `https://` URL that matches none of the git forms becomes a `url` marketplace source, a direct link to a `marketplace.json`. Claude Code downloads only that file, so the marketplace's plugins can't use relative-path sources.